A renovation firm's office manager tracks every job on shared boards. On Monday mornings she has to update statuses, hand out new work and see how far each job has come, and she would like to do it while talking things through with her AI assistant.

Her boards are in monday.com, which became an interactive connector in Claude with Anthropic's January 26, 2026 announcement. Interactive connectors are tools that show up directly in a Claude conversation, using MCP Apps. The monday.com connector lets users manage their work, run projects, update boards, smartly assign tasks and visualize progress with insights. Since the tool appears in the chat, she can see what is happening and collaborate in real time. She connects apps at claude.ai/directory in the "featured" section.